Expense claims need receipts attached. An office-automation agent completes the reimbursement form in a web portal, but Claude has no way to put the scanned PDF into the attachment field.

The browser use tool (`browser_toolset_20260801`) on the Claude API has a `file_upload` member for this. It is disabled by default, so turn it on in `configs`:

```json
{
  "type": "browser_toolset_20260801",
  "configs": {
    "file_upload": { "enabled": true }
  }
}
```

The member takes `target: RefTarget`, a reference to the file-input element, and sets that element's files. They come from `paths` on the executor's filesystem, from `document_ids` that your application has staged, or from both. At least one of the two is required. Leave `file_upload` off unless the task needs it. Pages are untrusted input, so run the browser and executor in a dedicated container or virtual machine with no access to sensitive filesystems.